On hearing that Claude authors about 80% of the code merged at Anthropic, a board member asks whether anyone is still checking what reaches production. Deputy CISO Jason Clinton answered this directly in his July 21, 2026 article "How Anthropic secures its AI-native software development lifecycle": agents aren't merging code to production unchecked. Anthropic tiers its codebase by risk and makes deliberate decisions about which parts to automate. Entire codebases have strict human approval processes.

Where code is reviewed and merged by Claude, human accountability is still central, Clinton said, and two mechanisms support it. Every approval is logged together with the signals and reasoning behind it. Humans then review a sample of those approvals that is weighted by risk.